Two teams run self-hosted workers for Claude Managed Agents (beta), one written with the Python SDK and one with the Go SDK. Each team wraps an MCP server and configures no timeout on its MCP client. When a call to that server hangs, both teams see the same delay: the error tool result appears after 325 seconds. The mechanism they share is the worker's tool call limit, which acts as the fallback in Python and in Go when nothing else ends the call.